**Q: Does it matter that my Agent Skill says "extract" in step 1 and "retrieve" in step 4? They mean the same thing.**

It matters, and because they mean the same thing you should settle on one. Alternating between synonyms is bad practice in a Skill's instructions, since consistent terminology helps Claude parse and follow them. Choose a single term for each concept and use it from start to finish.

Three typical clusters to clean up:

- Replace a mix of "extract," "pull," "get" and "retrieve" with "extract" everywhere.
- Replace a mix of "field," "box," "element" and "control" with "field."
- Replace a mix of "API endpoint," "URL," "API route" and "path" with "API endpoint."

In your case, rewrite step 4 so that it also says "extract."